**Q: Zoom plugin for Claude, Virtual Agent campaign on web plus mobile. Which skills, what order?**

The "Virtual Agent Campaign Web and Mobile Wrapper" use case in the partner-built Zoom plugin (GitHub repository anthropics/knowledge-work-plugins) gives a skill chain, its ordered list of plugin skills, with four steps:

1. `virtual-agent`
2. `virtual-agent/web`
3. `virtual-agent/android` or `virtual-agent/ios`
4. `contact-center`

The general Virtual Agent skill comes first and the web skill second. Step three is the only branch, where the choice is between the Android skill and the iOS skill. The chain finishes with `contact-center`. A team building an iOS wrapper, for example, would go from `virtual-agent` to `virtual-agent/web`, then `virtual-agent/ios`, then `contact-center`.